A platform engineer has already decided which external tools Claude may load when developers code on their own laptops. The team now starts working on shared cloud machines over SSH, and she begins drafting a second set of Claude Desktop settings just for that case.

Her existing keys already apply. In a Claude Desktop SSH remote session, where the Claude Code engine runs on the remote host, four Claude Desktop settings decide which MCP servers load: `isLocalDevMcpEnabled`, `managedMcpServers`, `allowedPluginMcpServers`, and `deniedPluginMcpServers`. They act as they do for a local Code session, one that runs on the user's device. To predict which servers load remotely, she starts from the values of those four keys. Where a loaded server then runs, on the device or on the host, is a separate question that depends on how the server was added.